Before Claude can reach a Blender scene in a working session, the connection must be switched on from Blender's side, assuming the Blender connector is already added in Claude Desktop and its add-on is installed. With the project open, choose Edit > Preferences > Add-ons. The control to enable, or the 'start MCP server' button to click, is found under the BlenderMCP tab.